The Claude Sonnet 5 price list has five token rates, all per million tokens (MTok):

| Item | Price per MTok |
| :-- | :-- |
| Input | $2 |
| Output | $10 |
| 5-minute cache write | $2.50 |
| 1-hour cache write | $4 |
| Cache read | $0.20 |

The three cache rows apply to prompt caching. Requests sent through the Batch API receive a 50% discount on input and output.